When a user wants outside legal help, or has a question about an RFP (request for proposals) that they hold in Lumnia, one part of the Lumnia plugin for Claude is meant for the job. Tasks in its scope include writing a draft request for law firms, responding to the questions Lumnia asks, and reviewing, editing and approving that request. The component is named `lumnia-requests`.